`<sample_data>` is the last element inside `<project_specification>` in `prompts/BUILD_PLAN_TEMPLATE.md`, from the archived anthropics/riv2025-long-horizon-coding-agent-demo repository. It asks the author of a BUILD_PLAN.md for realistic data that the coding agent should seed into the application:

```
<sample_data>
    <!-- Provide realistic sample data the agent should seed into the application.
         This helps with testing and makes demos look realistic.
         Include sample values for each entity type. -->
</sample_data>
```